The New Relic connector gives Claude lookup and review abilities within a connected New Relic account. On the lookup side, it can find entities, dashboards and related services. On the review side, it covers alert policies, open issues and incidents. The connector's listing in the Claude marketplace names these capabilities alongside NRQL querying, telemetry analysis and report generation.